**Tax and VAT IDs on paid Claude subscriptions**

A Tax ID or VAT (value-added tax) ID is the number that identifies a person or business to a tax authority. Subscribers to Claude's Pro, Max, or Ultra plans may be able to attach such an ID to their account at signup, but the option is not offered to everyone. Whether it is available depends on the subscriber's location.

Claude works this out from the address. The signup flow asks for address information first, and the Tax or VAT ID field shows up afterward only if that address is eligible for tax purposes. Someone whose address does not qualify will not see the field during signup. For those who do see it, the field is optional.

The address matters beyond that one field. On a paid Claude account, the billing address determines the tax jurisdiction, meaning the place whose tax rules apply to the subscription.

Signup is not the only opportunity to supply an ID. A subscriber can add one later, or change one already on file, from the account's billing settings. Timing has a consequence, though: any update to billing details takes effect for future billing cycles only. An invoice that was already completed cannot be updated retroactively, so an ID added partway through a subscription will not be written onto invoices issued before the change.